Not every line of a shared runbook applies to every install. At a stage-lighting rental firm, two developers have each put a Claude Enterprise MCP tunnel behind the office forward proxy, and both are looking at a cleanup task that closes the direct path to Anthropic.

The task, finishing the egress policy, has a condition. It is for a running tunnel stack on which the forward proxy was added under `mcpServers` in the Helm chart's egress policy. The first developer's live Helm stack has that entry in `networkPolicy.egress.mcpServers`, so it qualifies. The second developer's install runs on Docker Compose, so the condition isn't met.

For the Helm stack, wait until the tunnel client's `doctor` check shows each pod using the proxy. Then give `networkPolicy.egress.anthropic` the proxy's IP ranges and port, remove only the proxy from `mcpServers`, and apply the change.